**One screen for "can I make payroll"**

An owner worried about payday needs the answer on a single screen, and that is why an HTML page in the house style is chosen when the stored preference is "best for skill." The same page is the default format. It opens with a stat tile showing the cash verdict, lists the invoice reminders that went out with their expected collections in tabular-nums, marks projected cash as projected, and shows the staged run's totals with a pill on each unresolved flag. This layout is the visual artifact specified by plan-payroll, a skill in Anthropic's Small Business plugin.